**Questions and Answers: After a Participant Stops**

The answers below describe Sections 7.1 and 7.2 of the NIH/FDA clinical trial protocol template, distributed as `FDA-Clinical-Protocol-Template.md` with the clinical-trial-protocol skill in Anthropic's `anthropics/healthcare` repository.

**Does safety follow-up end when the study intervention ends?**
No. Section 7.1 asks authors to describe how they will continue following participants who discontinue the intervention but remain in the study. It says reasonable efforts must be made to undertake the safety follow-up procedures that the protocol specifies, so as to capture adverse events (AE), serious adverse events (SAE) and unanticipated problems (UPs).

**When may an investigator remove someone from the study altogether?**
The example text in Section 7.2, offered as a guide to customize, gives six reasons. Pregnancy and significant study intervention non-compliance come first. The third is any clinical AE, laboratory abnormality, or other medical condition or situation under which continuing "would not be in the best interest of the participant." The fourth is disease progression that requires the intervention to be discontinued. The fifth arises when the participant meets an exclusion criterion, either newly developed or not previously recognized, that precludes further participation. The last is being unable to receive the intervention for "[x] days/weeks," a number the author supplies.

**What does a participant with an implanted device get told on leaving?**
For studies of implantable devices, Section 7.2 says the protocol should discuss the pertinent information provided to withdrawn or discontinued participants. Its examples cover whether removal of the device is possible and how it is done, battery replacement, obtaining replacement parts and whom to contact.